To stop a long job on another system from holding up a conversation with Claude Opus 5, answer the tool call immediately with a `tool_result` block and set its `status` to `"running"`. The call then stays open until your application sends a final result. Also add the wait tool to `tools` in the Messages API request, so that Claude Opus 5 has something to call when only the pending result is left. These two steps together enable async tools.